A lab technician uses Chat in Claude Desktop on third-party (3P), mostly for text questions and sometimes with a data file attached. He wonders whether a virtual machine (VM) starts for every chat, and whether it can do everything a task can.

Advanced file analysis, the feature that runs code against attached files, uses the same isolated local VM that tasks use. For Chat, the VM starts only on the first analysis call, or at the start of a turn with files attached. A plain question with no attachment and no analysis call doesn't start it for that chat.

Each command runs independently, and the execution environment is intentionally narrower than a task's sandbox. For example, attached files and project folders are read-only there, while the conversation's scratch directory is writable.